**Code review: upgrading a tooling repository to Claude Code 2.1.281**

This review checks a pull request against changes in Claude Code 2.1.281, released on September 23, 2026.

**Shared `settings.json`**

```json
{ "attribution": false }
```

Please revert this. The release added the boolean to hide all commit and PR attribution, but older CLI versions skip a settings file that holds it. This file is shared with teammates who have not upgraded, so keep `attribution` in its object form.

**Self-hosted runner wrapper**

```bash
exec claude "$@" --append-system-prompt "$(cat team-rules.txt)"
```

This needs to change. Self-hosted runners switched to handing system prompts to Claude Code as private files, so that large prompts no longer failed the launch. A wrapper or `command` hook that appends a prompt must use the file flags: `--append-system-prompt-file` here, and `--system-prompt-file` in place of `--system-prompt`.

```bash
exec claude "$@" --append-system-prompt-file team-rules.txt
```

**Plugin `.mcp.json`**

The new entry has a `${user_config.*}` reference that I cannot find declared. Run `claude plugin validate`. Its MCP server checks, added in this release, reported undeclared references of that kind, insecure URLs, and entries that would be silently dropped at load.

**Claude apps gateway config**

One `managedMcpServers` entry has an `envHelper` path that starts with `\??\`. The release made the gateway refuse to start on that prefix and on `/??/`, a path form that the then-current Claude Desktop refused to run. Rewrite the path before merging.